No comment box and no request for a written answer while attesting to a security control in claude.ai: this is what the Security posture page looks like for an organization that is unable to save comments. Using customer-managed encryption keys (CMEK) or zero data retention (ZDR) for Claude Code does not override the restriction. The cause can be a data-handling setting, and the settings of a HIPAA-ready Enterprise plan are one example.